**Q: How much jargon should go into content for executives compared with engineers, according to the Brand Voice plugin?**

The Brand Voice plugin, built by Tribe AI for Claude Cowork, answers this with a tone dimension called technical depth, which has three levels. Executive audiences get Low depth: outcome-focused writing, benefits over features and no jargon. Cold outreach and social media sit at Low as well. Technical audiences get High depth, with technical terminology, architecture details and specs, and the same level applies to implementation proposals and API docs. Medium depth lies between them. It explains industry terms when needed and suits mixed audiences, product demos and mid-funnel content.